# Worked Example: Planning a Support Agent with the Claude Cookbooks

Suppose a developer plans a customer support agent on the Claude API and uses the Claude Cookbooks (anthropics/claude-cookbooks on GitHub) as a reading list. The plan has three stages.

**Stage one: tools.** The agent must act through external functions, so she begins in Tool Use and Integration, the category on integrating Claude with external tools and functions to extend its capabilities. Her closest match is `tool_use/customer_service_agent.ipynb`. Because order data sits in a database and some answers involve arithmetic, she also reads `misc/how_to_make_sql_queries.ipynb` on SQL queries and `tool_use/calculator_tool.ipynb` on calculator integration.

**Stage two: knowledge.** Product information must come from outside the model. Third-Party Integrations covers retrieval augmented generation, which supplements Claude's knowledge with external data sources. She studies the notebook on vector databases with Pinecone, the notebook on web pages, and the guide to creating embeddings with Voyage AI.

**Stage three: tuning.** With a working agent, she turns to two measurement recipes. In `cost_optimization/cost_optimization.ipynb`, a cost optimization checklist is worked through on an agent while pass rate and cost per task are measured. The aim is the Pareto-optimal configuration, one where improving either number would worsen the other. In `latency_optimization/latency_optimization.ipynb`, the latency levers are worked through on an agent, with time to first token, task time and accuracy as the measurements. That notebook's selection rule is to pick the fastest configuration that clears the developer's quality bar, so she decides what her bar is before comparing configurations.